The workstations in a materials testing lab have monitors of several sizes. A developer automating the instrument vendor's desktop program has started a lookup table of screen widths and heights, planning to send the right pair to Claude for each machine.

That table has no place in the request. With Claude Platform's computer use tool, in which Claude views screenshots and issues mouse and keyboard actions, the `computer_toolset_20260801` entry takes no display dimensions. It takes no `name` either:

```json
{
  "tools": [{ "type": "computer_toolset_20260801" }]
}
```

The frame of reference is the screenshot itself. Coordinates are expressed in the pixel space of the screenshots that the application returns. When Claude asks to click at some position, the lab's application should read that position as pixels within the image it sent back.